**Wrong app type and incomplete configuration in Zoom Team Chat apps**

Choosing Server-to-Server OAuth instead of General App (OAuth), and leaving required configuration unfinished, each produce a recognizable symptom in a Zoom Team Chat app. According to the Zoom plugin's team-chat setup guide, the wrong app type shows up as scopes not appearing, so the check is to confirm a General App (OAuth) was created. Unfinished steps in Basic Info or Features show up as an app that can't be added, and completing them all resolves it.